A real-estate marketing app needs its agent to build listing slide decks and to follow the brokerage's own photo-caption rules, which were uploaded earlier. The developer's draft config refers to the uploaded rules by a friendly name, `"caption-rules"`, in the same style as the slide-deck entry.

The two kinds of skill in Claude Managed Agents are identified differently. Each entry in the agent's `skills` array has `type`, `skill_id` and an optional `version`. For Anthropic's pre-built skills, `type` is `"anthropic"` and `skill_id` is a name such as `"xlsx"`, `"docx"`, `"pptx"` or `"pdf"`. For an organization's own skill, `type` is `"custom"` and `skill_id` is the ID from the Skills API. The corrected TypeScript entries for `client.beta.agents.create()`:

```ts
skills: [
  { type: "anthropic", skill_id: "pptx" },
  { type: "custom", skill_id: "skill_abc123", version: "latest" },
],
```

Agent creation uses the `managed-agents-2026-04-01` beta, whereas the Skills API needs no beta header.